**`kubectl rollout restart deployment` in the environment switch**

This command is the last of three that switch a self-hosted Claude Managed Agents environment on GKE to Agent Sandbox `v1beta1`, following the warm-pool deletion and the sandbox chart's `helm upgrade`:

```bash
kubectl -n cma rollout restart deployment
```

It restarts the dispatcher, which polls the server for work and assigns each session a sandbox pod, along with any egress gateway. Substitute the environment's own namespace for `cma`. The rest of the move has to wait until the chart upgrade has succeeded.